**Claude Tag Activity Feed events and their neighbors**

Claude Tag Activity Feed events are the tool for finding out who changed a setting. They sit beside two other approaches, each with its own job. Syncing settings from version control checks Slack channels against configuration that you keep. A settings audit through the Claude Tag API (beta, for Claude Enterprise organizations only) shows which settings apply in each channel, which level each comes from, and where Bundles of access are attached.